**`SYSTEM_PROMPT` shared by `prewarm_cache()` and `respond()` (Anthropic Python SDK)**

`SYSTEM_PROMPT` is a list holding one text block with an explicit `cache_control` breakpoint. Both functions pass it to `claude-opus-5-6`: `prewarm_cache()` writes the prompt cache with `max_tokens=0` and a placeholder message, and `respond()` handles the real request. The default 5-minute TTL still applies to the warmed entry.

```python
client = anthropic.Anthropic()

SYSTEM_PROMPT = [
    {
        "type": "text",
        "text": "You are an expert software engineer with deep knowledge of distributed systems...",
        "cache_control": {"type": "ephemeral"},
    }
]


def prewarm_cache() -> None:
    client.messages.create(
        model="claude-opus-5-6",
        max_tokens=0,
        system=SYSTEM_PROMPT,
        messages=[{"role": "user", "content": "warmup"}],
    )


def respond(user_message: str) -> anthropic.types.Message:
    return client.messages.create(
        model="claude-opus-5-6",
        max_tokens=1024,
        system=SYSTEM_PROMPT,
        messages=[{"role": "user", "content": user_message}],
    )
```